`max_concurrent_calls` (TypeScript: `maxConcurrentCalls`; Go: `MaxConcurrentCalls`) is the `EnvironmentWorker` option that caps how many of a session's tool calls run at the same time in a self-hosted Claude Managed Agents environment (beta). The default of 1 makes calls run one at a time. Raising it lets calls from different session threads run concurrently, so your tools must be safe to call concurrently. To remove the cap, use `None` in Python, `null` in TypeScript or `-1` in Go.

```python
worker = EnvironmentWorker(
    client,
    environment_id=environment_id,
    environment_key=environment_key,
    max_concurrent_calls=None,
)
```